A ski resort is moving its lift-staffing agent from the Messages API to Managed Agents, staying on Claude Opus 4.8. The migration checklist has an open item: make sure the model still reasons after each weather lookup. Nobody can recall having switched that on.

The behavior is interleaved thinking, meaning thinking that happens between tool calls, and it is part of adaptive thinking. In the Messages API it is on by default, which explains why the team never enabled it separately. In Managed Agents it is always on, because Managed Agents sets adaptive thinking itself.

The item can be closed with no configuration. One caveat holds in both products: under adaptive thinking, Claude Opus 4.8 determines when a result needs more thought, and it often skips thinking when the next call is obvious.